# How to manage allowed email domains on a Claude Team or Enterprise plan

An organization on a Claude Team or Enterprise plan has an allowed email domain for its team members. That domain is set at the start: it is the domain of the email address used to create the organization. An organization created from an address ending in @example.com has @example.com as its allowed domain.

## Who can add more domains

Owners can add further domains once the account exists. This option applies to organizations that are not using domain capture.

## Adding a domain

1. Find Domains and click "Add or edit domains."
2. A modal titled "Update organization email domains" appears. Type the new domain there.
3. Click the "+" button, which adds the domain.
4. Finish by clicking "Save."

## Removing a domain

Removal happens in the same place. An Owner opens the "Update organization email domains" modal and clicks the trash can icon that sits to the right of the domain to be removed.

## Public email domains

The rules differ for the person who creates the account and for everyone else. The creator has to use a business email address. Other members of the organization have more flexibility, because public domains such as @gmail.com, @yahoo.com and @hotmail.com can be added as allowed domains for them. An Owner who wants to include a colleague with an @yahoo.com address, for instance, adds that domain with the four steps above, provided the organization is not using domain capture.